A usage report built on the classic project usage endpoint of the Claude Enterprise Analytics API leaves out the new projects experience, because that endpoint covers only classic projects. Claude Enterprise organizations using the new projects experience, which is in beta, get its daily usage from a different endpoint of the same API:

```
GET /v1/organizations/analytics/projects
```